**Q: How is downtime broken out on a pulse day record, and what happens to stops nobody gave a proper reason for?**

The claude-for-manufacturing pulse day record lists downtime in `downtime_by_reason`, where each entry has `reason_code`, `minutes` and `events`. The total is in `downtime_minutes_total`. Both fields cover ranked records only, and both are null when the downtime export is missing.

Downtime coded `Other` or left blank is captured in `uncoded_share`, shaped `{events, minutes, of_events, of_minutes}`. From the contract's worked example:

```yaml
downtime_by_reason:
  - { reason_code: MECH-01, minutes: 51, events: 1 }
  - { reason_code: MECH-03, minutes: 44, events: 1 }
downtime_minutes_total: 95
uncoded_share: { events: 0, minutes: 0, of_events: 2, of_minutes: 95 }
```